**Q: I keep seeing the name Diode Computers next to Anthropic's. I'm a software person, so forgive me, but what do they actually do?**

Diode Computers designs and manufactures custom circuit boards with AI. Your background is a good way in, because Diode's toolchain turns circuit board design into a software problem. Anthropic's December 12, 2025 article "Making Claude a better electrical engineer" draws the comparison directly: software engineers can be more efficient with tools like Claude Code, and Diode applies the same techniques to electrical engineering. The goal is to help electrical engineers design boards that are ready to fab, meaning ready for fabrication, in hours.